**Setting up the same competitor review every quarter**

Every January, April, July and October, Dmitri, an analyst at an industrial equipment maker, reviews the same competitor. He keeps a text file of instructions that he pastes in again each time, and he points Claude to the same files again.

A project in Claude Cowork removes that repeated setup. Dmitri already has a working folder, meaning one folder on his machine that holds the competitor's pricing page PDF and datasheet, his positioning doc and the previous comparison deck, and that he has given Claude access to in the Claude desktop app. He creates a project from that folder. The sources and the instructions then stay attached to the project, so they are there when the next quarter's review comes around.

The folder alone covers a single comparison. Creating a project from it is the step for recurring work such as quarterly tracking.